**Q: Where should a "viewer" permission level live in an agent built on the Claude API: in the prompt or in my backend?**

In your backend, specifically in the code that runs Claude's tools. You can tell Claude about the restriction with a `role: "system"` message on a model that accepts system messages, and Claude treats it as an operator instruction. A system message still doesn't guarantee that Claude follows what it says.

So a limit such as read-only mode needs to be applied where tool calls are executed. If a viewer's session produces a call to your file-editing tool, the tool runner is what refuses it. The message informs Claude of the mode, and your application code enforces it.